**After a tool result comes back, does Claude get another chance to reason before choosing its next call?**

It does. On Claude Platform, thinking (the work that Claude does before it answers) isn't confined to the opening of a tool-using task. An agent can also reason between tool calls. The small inventory agent in Anthropic's example "Build an agent that thinks across tool calls" works this way.

Two cautions apply. First, don't count on thinking in every response. With adaptive thinking, Claude determines for each request whether to think, so one conversation can mix turns with and without it. Claude Fable 5.2, for instance, thinks before almost every reply at `high` effort and higher. Second, sending thinking blocks back to the Claude API is required during a tool loop, so your code must store them.